**What does one environment look like in the list results? I want to know which columns to put in my table.**

Going by the example response for the Claude API's beta List Environments method (`GET /v1/environments`), each entry in the `data` array has ten top-level fields. Identity and labeling come from `id` (`env_011CZkZ9X2dpNyB7HsEFoRfW`), `name` (`python-data-analysis`), `description` and `metadata`, which is an empty object in the example. The time fields are `created_at` and `updated_at`, both `2026-03-15T10:00:00Z`, plus `archived_at`, shown as null. The field `type` reads `"environment"` and `scope` reads `"organization"`. Finally, `config` is a nested object that holds the networking and package settings, so it won't fit a single flat column.